**How long to allow when stopping the orchestrator**

A platform engineer who restarts the orchestrator of a Claude Code self-hosted environment (public beta, Team and Enterprise plans) without cutting off running `spawn-runner` hooks needs two numbers: 70 seconds for the hooks to finish and 85 seconds before the supervisor's stop timeout ends. These values fit default settings. The 85 goes into the supervisor, written `TimeoutStopSec=85` in systemd or `terminationGracePeriodSeconds: 85` in Kubernetes. The 70 goes on the orchestrator's command line as `--shutdown-drain-sec 70`. Versions of Claude Code older than v2.1.299 exit at startup with `error: unknown flag --shutdown-drain-sec`.